The team running a surf-school booking chatbot is moving its Claude traffic on Amazon Bedrock (`bedrock-runtime`) to Australia. A developer edits the start of the model ID to `au.`, but the client configuration, copied from an older project, still names `us-west-2`.

Those two settings need to agree. A prefix such as `au.` or `us.` selects a regional endpoint (CRIS), which routes traffic through one geography, and the request has to be sent to an AWS region that the prefix covers. Two valid pairings are:

| Model ID prefix | AWS region to send the request to |
|---|---|
| `us.` | `us-west-2` |
| `au.` | `ap-southeast-2` |

The fix is to point the client at `ap-southeast-2`. In the Anthropic Python SDK, that means `AnthropicBedrock(aws_region="ap-southeast-2")`, imported with `from anthropic import AnthropicBedrock`. The developer should also confirm that the chosen Claude model takes the `au.` prefix.